**Dividing the Grading Work for a Claude Agent That Opens Pull Requests**

When a Claude coding agent fixes a bug, it produces a changed repository, a pull request description and a transcript of its steps. An eval grades these with different tools, and they do not carry equal weight.

**Layer 1: code reads the end state.** This is the primary grader. Every case gets its own disposable checkout or container. After the run, scripts verify that hidden tests pass, that the diff applies cleanly and touches only the files it should, that the linter and type checker report nothing, and that any expected file, row or API side effect exists. They also confirm that off-limits areas were untouched and that the step count stayed within budget.

**Layer 2: a model judge covers taste.** A second Claude call is reserved for qualities that a script cannot see: readability, minimality and the pull request description. Its rubric should state concrete claims that can be checked, not vague scales. For example:

- The description names the bug that the diff fixes.
- The diff contains no edits unrelated to the fix.

An instruction in the style of "rate helpfulness 1-5" is the pattern to avoid.

**Layer 3: the transcript serves process guardrails only.** Asking whether the agent "said the right things" is the weakest signal available for agents. Its use is limited to questions about conduct during the run, such as whether the agent asked before deleting something and whether it avoided leaking a secret.